**Getting an impact report first and edits second**

A maintainer who inherits a project full of `budget_tokens` settings may not know what depends on extended thinking, the Claude API's fixed-budget mode. Asking for a check with no edits shows what would break, and the `/claude-api` command takes that request:

```text
/claude-api check what moving off extended thinking changes in this project, as https://platform.claude.com/docs/en/build-with-claude/extended-thinking/migration describes. Don't edit code.
```

When the maintainer is ready for the conversion to adaptive thinking, the same command handles it with a different prompt:

```text
/claude-api migrate from extended thinking to adaptive thinking in this project, as https://platform.claude.com/docs/en/build-with-claude/extended-thinking/migration describes
```